**Q: Hi all! Our team runs Claude through Google Cloud (Anthropic managed), and I'd like to give one of our vault credentials a friendlier name and an environment tag. Could someone show a complete request?**

Use the beta Update a Credential endpoint at the Google Cloud (Anthropic managed) address:

```bash
curl https://claude.googleapis.com/v1/projects/$ANTHROPIC_GOOGLE_CLOUD_PROJECT/locations/global/workspaces/$ANTHROPIC_GOOGLE_CLOUD_WORKSPACE_ID/invoke/v1/vaults/$VAULT_ID/credentials/$CREDENTIAL_ID \
    -H 'Content-Type: application/json' \
    -H 'anthropic-version: 2026-10-21' \
    -H 'anthropic-beta: managed-agents-2026-04-01' \
    -H "Authorization: Bearer $(gcloud auth application-default print-access-token)" \
    -d '{
          "display_name": "Example credential",
          "metadata": {
            "environment": "production"
          }
        }'
```

Four variables fill in the URL: your project, your workspace ID, the vault ID and the credential ID. The `gcloud` command supplies an access token from application default credentials. The friendlier name goes in `display_name`, which takes 1-255 characters, and the tag goes in `metadata`. A string value there upserts the key, null deletes it, and omitted keys are preserved.